To keep Claude Code from changing files during a cleanup job in a scratch container, Arjun had added a deny rule for the Edit tool. When deletes of the working directory kept prompting, he removed the rule mid-session, and the prompts continued.

A deny or ask rule aimed at Bash, Edit or Read keeps the critical-path removal prompt on even with `CLAUDE_CODE_EVEN_MORE_DANGEROUSLY_SKIP_PERMISSIONS` set. This holds whether the rule existed at launch or Claude Code read it partway through, and deleting it afterward does not undo the effect. Arjun has to remove the rule and restart `claude`. To leave a tool such as Edit out, he should use `--tools` in place of a deny rule.

The variable works in `bypassPermissions` mode on Claude Code v2.1.311 or later. It allows `rm -rf ~` to run unasked, so it belongs only in isolated, disposable environments.